**Should I alert on every `session.thread_status_terminated` event?**

*We page on-call whenever a thread terminates in our Claude Managed Agents sessions, and a lot of those pages turn out to be nothing.*

Termination isn't always a failure. In Managed Agents (beta), `session.thread_status_terminated` fires when a thread, the event stream one agent runs in, ends. Example causes include these:

- The thread was archived.
- The thread hit an unrecoverable error.
- The thread was an advisor consultation thread and its consultation ended. The advisor is a model that the primary thread can consult mid-turn for guidance.

Only the second of these is an error. If you archive threads or have an advisor enabled, you will see terminations in normal operation. Use the event's `session_thread_id` and `agent_name` to identify the thread before deciding to alert.